**My Claude Managed Agents client seems deadlocked. It confirmed the third custom tool call of a turn and blocks until the server echoes the `allow`, but the echo hasn't come. The first two calls are still queued behind that wait.**

The queued calls are the likely cause. The server's echo of your `allow` on the stream can wait for the turn's earlier calls, so a client that holds those back can end up waiting on itself. Answer the first two calls without waiting for the echo, and run the third tool once it arrives.

Keep the echo check itself. It exists because a `user.tool_confirmation` for a call that an interrupt closed still returns 200 and gets no echo. If that's what happened here, skip the call.